Session, Events, Tools, Resources, and Threads are the five tabs of the Inspector, a side panel in the Claude Console's session viewer that you can resize and that holds details about a Claude Managed Agents (beta) session. The Session tab covers the session as a whole: its details and metadata, along with its cumulative cost over time. When the session has a budget set, the tab also shows spend against that budget.